**Laptop habits meet the cluster**

For months, a developer at a podcast-hosting company collected her show-notes agent's server statistics on one machine, and no other computer could read them. She now plans a move to Kubernetes and expects the same privacy by default.

The statistics come from the Prometheus metrics endpoint of self-hosted Claude Managed Agents. It is off by default and asks for no credential, so where it listens decides who can read it. On her machine she had set `OTEL_METRICS_EXPORTER` to `prometheus` with no address. That makes it listen on `localhost:9464`, which only the same machine can reach.

The server Helm chart behaves differently. Turned on there, the endpoint listens on port 9464 of every server pod, and anything with a route to a pod's address can reach it. She needs a NetworkPolicy that blocks the traffic she doesn't want.